Presien is a physical AI startup based in the Asia Pacific region. It runs its own computer vision models directly on heavy machinery used in construction and mining, where they detect safety hazards and blind spots in real time. According to Anthropic's customer case study on the company, Presien spent six years building these models and its proprietary data infrastructure.